**Custom commands in Claude Code**

Custom commands, the files kept in `.claude/commands/`, have been merged into skills in Claude Code. Existing command files keep working. Claude can also invoke them without you typing the command. If you want to stop Claude from invoking a particular command on its own, edit the command file and add this line to its frontmatter:

```yaml
disable-model-invocation: true
```